**I've triple-checked the spelling of the name I send in `model`, and Claude in Microsoft Foundry still says `Model not found`. What else could it be?**

Two other causes are worth ruling out. The first is that the model has not been deployed yet. Foundry requests address a deployment by its name, so a correctly spelled ID such as `claude-haiku-5-5` for Claude Haiku 5.5 works only after you have deployed that model. The second is geography: the model or deployment may not be available in your Azure region.

Both checks apply equally to the sibling error, `Deployment not found`. Also confirm that the name you are spelling so carefully is the deployment name, since a custom deployment name can differ from the model ID.